Whether a chained workflow can begin in Anthropic's Small Business plugin depends on one thing: the connector requirement of the lead skill in the chain. A missing connector for an optional leg does not decide the start, because that leg degrades on a per-skill basis. This inheritance of requirements from chained skills is how the plugin's slash commands, including `/plan-payroll` and `/reactivate`, get their gates.